**Runway Dev plugin for Claude: it can manage my Model Routers and avatars too, correct?**

Correct, provided the plugin is connected to your Runway Dev account. The Runway Dev listing in the Claude marketplace names two things you can manage through that connection: Model Routers and real-time avatars. For avatars, the listing's wording is "existing real-time avatars", so the management it describes applies to avatars that already exist. Routing gets a second capability as well: you can inspect recorded routing decisions, meaning you can look at decisions that were recorded, in addition to managing the Model Routers themselves. All three of these functions depend on the link between the plugin and your Runway Dev account.